**Q: Some jobs on my MCP server take a long time to finish. Is there a way to hand the client a sort of ticket so it can check back later?**

Yes, the Tasks extension does this. Besides its server and client primitives, the Model Context Protocol (MCP) supports optional extensions that build on the core protocol, and Tasks is one example. With it, a server returns a durable handle for a long-running request. The client can then poll for status and retrieve the result later.

That handle is the ticket you describe. Keep in mind that Tasks is an optional extension and is not among the core server primitives, which are tools, resources and prompts.